**`/etc/claude-desktop/managed-settings.json` and the proxy key**

`/etc/claude-desktop/managed-settings.json` is the file where you pin a proxy for Claude Desktop on 3P on Linux. Add the key alongside your other settings:

```json
{
  "egressProxyUrl": "http://proxy.example.com:8080"
}
```

A local configuration file on any platform takes the same JSON. Quit and reopen Claude Desktop afterward, because the key is read once at launch. Releases before 1.44121.1 ignore it.